**Should I just enable Send file content to be thorough? Any downside?**

Enable it only if your AI security server needs the file's bytes. In Inference hooks file checks (beta, Claude Enterprise), **Send file content** adds the whole file to file frames where the upload route can send it, and that can include parts the app doesn't show. Your server must accept request bodies up to 64 MiB, or you can lower **Largest file size (MB)** so that the frames fit.

Note how it interacts with its parent switch. Turning **Check files** off also switches **Send file content** off, and your file size limit stops applying. When you re-enable **Check files**, **Send file content** remains off until you turn it on again yourself.